Collecting the IDs of all Claude models in Python is a matter of looping over the right thing. Reaching into `.data` is the mistake to avoid. Pagination is handled automatically when the loop runs over the page object itself, which the Anthropic Python SDK returns from its Models API call `client.models.list()`:

```python
all_ids = [m.id for m in client.models.list()]
```